**Explaining annotated screenshots to Claude**

Screenshots from a recorded demonstration carry click markers that the live screen lacks, so the prompt sent to Claude has to account for them. Anthropic's computer and browser use best-practices article of May 13, 2026 supplies this wording:

```
ABOUT THE SCREENSHOTS:
- Each screenshot shows the screen state when an action was taken
- BLUE CIRCLES mark where the user clicked — these are recording annotations
- The blue highlighting is NOT part of the actual interface
- Your own screenshots will NOT have these markers
```

Above these lines sits a list of the recorded actions, one per line in the form "Step N: description". Both parts are wrapped in a `<demonstration_context>` block, which the article's sample function `generate_playback_context(steps)` returns.